**Q: How do I see which spend limits are in effect for my Anthropic organization from Go? I expected a type called something like `EffectiveSpendLimit`.**

The method you want in the Anthropic Go SDK (anthropic-sdk-go) is `client.Organization.SpendLimits.Effective.List`, and its items are typed `anthropic.SpendSummary`, not the name you guessed. Pass a `context.Context` and an `anthropic.OrganizationSpendLimitEffectiveListParams` value. The SDK calls GET /v1/organizations/spend_limits/effective and hands back the organization's effective spend limits as a page, `*pagination.PageCursor[anthropic.SpendSummary]`, together with an `error`. Note the `Effective` step in the chain between `SpendLimits` and `List`.

```go
// query is an anthropic.OrganizationSpendLimitEffectiveListParams
page, err := client.Organization.SpendLimits.Effective.List(ctx, query)
if err != nil {
	return err
}
```